In Anthropic's TypeScript SDK, `configs` is a property of the options object given to a beta browser toolset driver's constructor. It switches members, the individual browser operations that Claude can call, on or off through an `enabled` boolean, and it lists only the members that change. This sample assumes your driver class `MyBrowser` has an implementation of `read_console`:

```typescript
const browser = new MyBrowser(backend, {
  configs: { read_console: { enabled: true }, navigate: { enabled: false } }
});
```